Google Cloud credentials are how an application proves its identity on Claude Models on Google Cloud (Anthropic managed). This applies to ordinary model requests and to administrative calls such as managing workspaces through the Admin API. Code that relies on a key for authentication has to switch methods, because the platform supports neither regular API keys nor Admin API keys.